**Where in the event sequence a streamed citation shows up**

Between the opening and closing of a text block in a Claude API stream, a client sees deltas for that block's words and for its references, all tagged with the same `index`:

```sse
event: content_block_start
data: {"type": "content_block_start", "index": 0, ...}

event: content_block_delta
data: {"type": "content_block_delta", "index": 0, "delta": {"type": "text_delta", "text": "According to..."}}

event: content_block_delta
data: {"type": "content_block_delta", "index": 0, "delta": {"type": "citations_delta", "citation": {"type": "char_location", "cited_text": "...", "document_index": 0, ...}}}

event: content_block_stop
data: {"type": "content_block_stop", "index": 0}
```

Words travel as `text_delta`; the reference, nested under `citation`, travels as `citations_delta`.